"I'll just type my login here and you can set it up," says the owner of a heating repair shop who wants Claude to read his work orders. The build-connector skill in Anthropic's Small Business plugin treats asking an owner to paste a password as its most serious failure. It gives two reasons. A password in a conversation is a credential sitting in a place it was never meant to be, and it usually grants far more access than the integration needs. The skill shows this message as the one to avoid:

```
What's your ServiceTrade login? I'll set up the connection.
```

Its better version tells the owner that the job needs a read-only API token instead of a login, and that the token should be added through the connector settings rather than pasted into the chat.